A finance controller at a publishing house is reconciling the month's Claude costs and wants a history of changes to spending caps on usage credits. The developer helping her searches for activity names beginning with "usage_credit" and comes up empty.

In the Claude Compliance API, usage credit activities carry the prefix `extra_usage_`. For spend limits, the feed at `GET /v1/compliance/activities` offers `extra_usage_spend_limit_created`, `extra_usage_spend_limit_updated` and `extra_usage_spend_limit_deleted`. Decisions on requests for a higher limit appear as `extra_usage_spend_limit_increase_request_approved` or `extra_usage_spend_limit_increase_request_denied`.

Two more types complete the group. `extra_usage_billing_enabled` records that usage credit billing was enabled for an organization, and `extra_usage_credit_granted` records that a promotional usage credit grant was claimed.

```http
GET /v1/compliance/activities?activity_types[]=extra_usage_spend_limit_updated&activity_types[]=extra_usage_spend_limit_increase_request_approved
```